**Looking up Zoom Video SDK Linux result codes 0 to 10 and 100**

A result of 0 from the Zoom Video SDK for Linux is `Success`. Code 1 is `Wrong_Usage`, 2 is `Internal_Error`, 3 is `Uninitialize` and 4 is `Memory_Error`. Codes 5 and 6 are `Load_Module_Error` and `UnLoad_Module_Error`. Code 7 is `Invalid_Parameter`, 8 is `Call_Too_Frequently`, 9 is `No_Impl`, 10 is `Dont_Support_Feature` and 100 is `Unknown`. Each full name carries the prefix `ZoomVideoSDKErrors_`, and the Zoom plugin's reference (anthropics/knowledge-work-plugins) lists them in the enum `ZoomVideoSDKErrors`.

```cpp
ZoomVideoSDKErrors_Call_Too_Frequently = 8,
```